`partial_key_hint` is a field in the example response of the Claude API's Enable API Key endpoint (`POST /v1/organizations/api_keys/{api_key_id}/enable`, beta organization API), which turns a disabled key back on. The field shows the key in shortened form, with a beginning and an ending joined by three dots:

```json
"partial_key_hint": "sk-ant-api03-R2D...igAA"
```